**Q: I put a number without quotes in `otlpResourceAttributes` and now none of my attributes show up on some machines. Why?**

Those machines are probably running a Claude Desktop version older than 20.10192.0. Before that release, a single unquoted value makes the app ignore every attribute in `otlpResourceAttributes`, the key that adds attributes to the Claude Desktop on third-party (3P) telemetry export. From 20.10192.0 onward, a value can be an unquoted number, `true`, or `false`:

```json
{"cost.center": 4711}
```

Either update the older devices or put quotes back around the value. Even on newer versions, keep the quotes on any ID whose digits must arrive unchanged, such as one with leading zeros or more than 15 digits.